Mei, a mobile developer, wanted her running Claude Code session to pick up the version installed on her machine without losing the conversation she had built up all morning. She tried to restart, and Claude Code refused:

```
Can't restart while Remote Control is connected. To use the installed version, exit and start Claude Code again, then run /resume.
```

Her session had Remote Control connected, and Claude Code cannot restart in that state. The message gives the route around it, in three steps:

1. Exit Claude Code.
2. Start Claude Code again, which gets her onto the installed version.
3. Run `/resume`.

The order matters: `/resume` comes last, in the newly started Claude Code. For a session with Remote Control connected, this manual exit and relaunch takes the place of the restart that Claude Code declined.